**Q: Should Agent Skills be written by hand, or is it reasonable to get Claude involved in authoring them?**

Involve Claude. The most effective development process for an Agent Skill uses Claude itself, split across separate instances with different jobs.

One instance, called "Claude A", works with you to design the Skill and refine its instructions. Other instances, called "Claude B", use the result: each is a fresh instance with the Skill loaded, and it tests the instructions on real tasks. You watch what Claude B does and carry those observations back to Claude A.

The arrangement works because Claude models have two relevant abilities. They can write effective instructions for agents, and they can identify what information an agent needs.